Workload authorization grants (beta) in self-hosted Claude Managed Agents give each agent an OAuth access token for calling a protected MCP server, and they place conditions on that MCP server. It must use the streamable HTTP transport. Its URL must be `https`, with no query and no `%` character. A URL such as `https://mcp.example.com/tickets` has the required form.